**Worked example: reading status and timestamps on a Claude Academy enrollment**

A training coordinator at a Claude Enterprise organization calls the Claude API's beta List Academy Enrollments endpoint, `GET /v1/organizations/academy/enrollments`. (Claude Platform, also called Claude Console, organizations and organizations with HIPAA readiness enabled do not have it.) One `BetaAcademyEnrollment` in the response includes these illustrative values, with the other fields omitted:

```json
{
  "course_title": "Claude Code 101",
  "status": { "type": "in_progress" },
  "created_at": "2026-12-03T16:20:00Z",
  "badge_issued_at": null,
  "updated_at": "2026-12-08T18:04:10Z"
}
```

*When did the member join the course?* On December 3, 2026 at 16:20 UTC. The `created_at` field holds the time of first enrollment as an RFC 3339 timestamp.

*How far along is the member?* The type `in_progress` means a lesson has been started. The alternatives are `enrolled` for a member who has enrolled, a completed status for one who has completed the course, and `withdrawn` for one who has withdrawn from it. Had the coordinator's script met a type it did not know, the correct reading would be "not completed".

*Does the member have a badge?* No. A null `badge_issued_at` means no badge exists yet for this course. Once a badge is issued, the field holds the RFC 3339 time of issue.

*What happened on December 8?* The record does not say for certain. The `updated_at` value is whichever came last among three events: Claude Academy recording the enrollment, a change to `status` or `badge_issued_at`, and the member moving the enrollment to this organization. A move from `enrolled` to `in_progress` would explain the date, and so would the member transferring the enrollment in. For the same reason, issuing a badge later would advance `updated_at` while `created_at` continues to show the first enrollment.